Strings beginning with `tkey_` fill the change log that a developer is assembling for a law firm's billing staff, who expected readable label names when colleagues retag claude.ai chats.

Those strings come from the `claude_chat_tags_updated` activity in the Activity Feed of the Claude Compliance API, for Claude Enterprise organizations. Tags are key-value labels that users set on chats, and the activity names only the IDs of the tag keys that changed. It never carries a key's text, and it never carries a value, old or new.

To turn an ID into words, get the tag key by its ID using an Enterprise Admin API key that has the `read:project_tags` scope. That is a different credential from the Compliance Access Key used for chat endpoints. For a tag's current value, read the chat's `tags` object from List chats or Get chat messages.